Privacy Triager is an agent in the `privacy-legal` plugin of Anthropic's Claude for Legal. It decides whether a processing activity needs a PIA (Privacy Impact Assessment), needs a mandatory GDPR DPIA (Data Protection Impact Assessment), or can proceed. PIA Generator, in the same plugin, generates a Privacy Impact Assessment in house format for a new feature or activity. The triage call and the assessment are drafts for attorney review, not legal conclusions. Privacy Triager's command comes first:

```
/privacy-legal:use-case-triage
/privacy-legal:pia-generation
```